A nested view with runs on the outside and threads inside needs two keys in Claude Managed Agents (beta). Names won't serve as the inner key, since several threads of one workflow run (the execution of a program the agent wrote) may report an identical `agent_name`, so use `session_thread_id` there. For the outer key, read either the thread or its `session.thread_created` event. Threads that no run created have `null` in that field, which is `workflow_run_id` (`workflowRunId` in Java, `workflowRunID` in PHP, `WorkflowRunID` in C# and Go).